**We run dozens of Claude Managed Agents sessions a day and dump every download into one folder. It's a mess. How would you organize it?**

Use one directory per session and one file per file ID. With the Python SDK's beta files calls, given `files` from `client.beta.files.list` for that session:

```python
import os

out_dir = os.path.join("session_files", session.id)
os.makedirs(out_dir, exist_ok=True)

for f in files.data:
    if not f.downloadable:
        continue
    out_path = os.path.join(out_dir, f.id)
    client.beta.files.download(f.id).write_to_file(out_path)
    print(f"Saved {f.filename} to {out_path}")
```

Passing `exist_ok=True` lets the script run again when the directory is already there. Every path component after `session_files` is an ID. The value in `f.filename` is untrusted: printing it so a person can match names to IDs is fine, while building a path from it is not.